Priyanka runs marketing analytics for a furniture retailer. Her report says that a spring email campaign lifted sales, and she wants a list of the ways the statistics could be fooling her before the brand director reads it.

The `/validate-data` skill in the Data Analyst plugin, part of Anthropic's knowledge-work-plugins GitHub repository, reviews an analysis for accuracy, methodology and potential biases. Its pitfall catalog includes seven "other statistical traps":

1. Simpson's paradox
2. Correlation presented as causation without supporting evidence
3. Small sample sizes leading to unreliable conclusions
4. Outliers disproportionately affecting averages
5. Multiple testing or cherry-picking significant results
6. Look-ahead bias
7. Cherry-picked time ranges that favor a particular narrative

The second and seventh bear directly on a campaign claim like hers. The skill's workflow reviews an analysis systematically against the catalog. Priyanka starts it with `/validate-data <analysis to review>`, supplying her report.